**Uploading a Safety Case response**

Before a teammate uploads a response to a Safety Case in your Enterprise Frontier Safeguards (EFS, in beta) S3 bucket, settle two things. The first is encryption: leave the bucket's default in effect, because choosing another KMS key makes the response unreadable to Anthropic. The second is access. Beyond the permissions for reading Transcripts and Safety Cases, the teammate's IAM policy has to allow `s3:PutObject` on `review-responses/*` and `kms:GenerateDataKey` on the key.